A museum digitizing its archive has a large pile of catalog entries to classify with Claude once a month. The developer wrote a slow warm-up loop because sudden volume on the Messages API kept causing 429 errors from ramp limits, the caps on how fast token usage on a model can grow.

The Message Batches API fits this job because ramp limits don't apply to it. It has a separate set of rate limits, shared across all models. One is a requests per minute (RPM) limit to all API endpoints. The other caps how many batch requests, the individual parts of a Message Batch, can be in the processing queue at one time.

The developer can submit the entries as Message Batches and plan around those two limits. Since all models share them, splitting the work between models adds no room.